**Q: For logging purposes, is there a timestamp on Claude Managed Agents stream events, and what moment does it capture?**

Yes. Every event on a Claude Managed Agents session stream carries `processed_at`, in ISO 8601 format. It is set when the event finishes processing, so it marks completion of processing.

Your logger should allow for `null`. The client-sent events `user.message` and `user.interrupt` show `processed_at` as `null` while they are queued behind earlier events, and get a timestamp once the agent processes them, so each appears on the stream twice. Three other types, `user.define_outcome`, `user.custom_tool_result` and `user.tool_result`, are processed on receipt and are echoed back with the field already populated.